Lena is writing an internal runbook so that future IT hires at her publishing company can recreate its Microsoft Intune setup. One step bothers her: to cover Claude for Intune, the managed version of Claude for iOS for Enterprise plans, she had to type an app identifier by hand, and she wonders whether that step is permanent.

It is temporary. Manual entry is needed because Claude for Intune isn't yet on Microsoft's list of protected apps. For now, an admin creating an app-protection policy chooses "Select custom apps" and enters the bundle ID `com.anthropic.claudeforintune`. Once Microsoft adds Claude for Intune to its protected apps list, admins will pick it from the list of public apps and won't use "Select custom apps." Lena can document the bundle ID method as today's procedure and note that selection from the public apps list replaces it after Microsoft lists the app.